**From demo target to real code with defending-code-reference-harness**

`defending-code-reference-harness` is the repository that accompanies Anthropic's guide "Using LLMs to secure source code" (May 27, 2026). It lets a team try the guide's find-and-fix loop, in which a threat model and sandbox are set up and the code then goes through repeated discovery, verification, triage and patching. Adoption happens in stages.

**Stage 1: the demo.** Clone the repository and run this in Claude Code:

```
/quickstart
```

An interactive workflow follows on a demo target, moving from threat modeling to scanning to triage.

**Stage 2: adapting the tooling.** Besides the interactive workflow, the repository contains an autonomous harness. A separate skill updates the harness for the user's environment:

```
/customize
```

**Stage 3: the team's own code.** The guide lays out this order:

1. Pick a service or package.
2. Bootstrap a threat model from the code and docs, and go through the interview.
3. Invest in building a sandbox of the environment.
4. Scan.
5. Verify the findings with an independent agent.
6. Triage by the team's criteria, and review every finding rated high and above.
7. Patch.
8. Re-scan periodically.

**Support for step 7.** The repository's patch skill takes the triage output as its input. For each finding it generates a candidate diff, and an independent reviewer agent checks every one of those diffs.